Deciding whether a Claude Managed Agents session needs a spend limit has to happen before the session exists. Consider a data-cleaning agent that turns out to search the web far more often than expected: if its session began uncapped, the API answers any attempt to attach a limit afterward with a 400. The mechanism that prevents this situation is the session budget, supplied through the optional `budget` field when the session is created. It acts as a hard ceiling on that single session, and its amount is counted in cents.